A contract-drafting tool is moving from "create, then post two messages" to a single startup request. Order matters, since the template must come before the edits. The developer is considering a short sleep afterward in case the messages have not been stored yet.

The sleep is unnecessary with Claude Managed Agents. Every event in a session's `initial_events` array is validated and persisted, in list order and with a server-assigned ID, before the create response returns. The result matches posting those events to the send-events endpoint immediately after creation, and that endpoint's per-event content rules apply unchanged. In the Python SDK:

```python
session = client.beta.sessions.create(
    agent=AGENT_ID,
    environment_id=ENVIRONMENT_ID,
    initial_events=[
        {"type": "user.message", "content": [{"type": "text", "text": "Template: standard lease."}]},
        {"type": "user.message", "content": [{"type": "text", "text": "Change the term to 24 months."}]},
    ],
)
```

The create response does not echo the events.